An internal platform team may validate every outgoing Claude API request against a fixed schema and discard anything unlisted. Developers behind that gateway who summarize their own conversations on a model with preserved thinking then have no way to select `"drop_block"` for the thinking in the turns they keep. Restoring the option takes two additions to the allowlist. One is the beta `thinking-binding-controls-2026-08-01`, carried in the `anthropic-beta` header, and the other is the request field `thinking.block_binding`.